A chief operating officer hears that the legal team has a tool for following up on the company's recent acquisition. He asks whether it can also plan the merger of the two email systems and redraw the reporting lines.

It is not built for that. The integration-management skill, in the corporate-legal plugin of Anthropic's anthropics/claude-for-legal repository, describes itself as the program management layer for the legal workstream that remains once outside counsel closes a deal. Business integration, IT systems and HR org design are expressly outside its scope.

What it covers is consents, contract assignments, entity rationalization, IP recordals and obligations under the purchase agreement (PA). Across that work it tracks four things: what is done, what is due, what is blocked and what needs a decision. The officer's systems and org-chart questions need a different home, while the open legal items belong in this tracker.